**Guarding existing work in Claude Code 2.1.359**

Several changes in Claude Code 2.1.359, released January 5, 2027, dealt with actions that can overwrite, damage, discard or cut off work.

The first concerned Write, the tool Claude uses to create files. The release improved it so that Claude checks for an existing file before creating one, instead of replacing that file without a word.

A second change addressed damaged text on Windows. When Claude replaced text through PowerShell in a UTF-8 file with a BOM (a byte order mark at the start of the file), non-English characters could turn into `?`. The release improved the PowerShell guidance so that Claude is less likely to do this. The change lowered the risk without promising to remove it, and files that were already changed aren't repaired.

The third involved `claude agents`, where pressing ctrl+x on a section and then pressing it again removes the sessions in that section. From 2.1.359, the first press says which sessions would lose uncommitted changes or git-ignored files, so the list can be read before the second press. The confirmation for removing a session also began saying when its conversation is kept.

Sandboxing, which runs commands under restrictions, received two changes. After a command has to run outside the sandbox, Claude goes back to running the following commands inside it. Exiting and pressing ← also gained a warning for the case where a sandboxed command that is still running will lose network access.

Running `claude --version` shows which version is installed.